A podcast tool transcribes long episodes in the background and then reports back to Claude. One finished transcript can't be delivered: the message thread answers with a 404 and the code `thread_not_found`, and the developer wants to save the conversation.

Recovery with async tools in the Claude Messages API is a replay. The app takes its own copy of the conversation and sends it in a new create request, the kind that starts a thread, with the transcript result included. This works because a create request takes every result that a request without `thread` would take.

The new thread is no guarantee against repeats. It can expire as well, and on some threads every request carrying a later result fails with the same error. The podcast tool keeps its own copy of the conversation current and handles `thread_not_found` on each later delivery.